**When the On-Call Kit grades its playbooks**

Anthropic's On-Call Kit (the GitHub repository anthropics/oncall-kit, a reference implementation that is not maintained) puts Claude in a team's incident channel, working from playbooks that setup drafts from the team's own incident history. The file `eval/replay.md` describes how those playbooks are tested: resolved incidents are replayed, and the resulting diagnoses are graded against what actually happened.

The replay evaluation is used at four moments. It serves as the gate in Phase 3 of setup, where the question is whether the mined playbooks work. It runs daily during the shadow period. It runs after any substantial change to a playbook. The fourth moment follows a major infrastructure change, such as a migration, a replaced tool or a new architecture, and the kit calls this "the one teams forget." Incidents for that run should come from after the change, because a playbook can rot when the system beneath it changes even though nobody has edited a word. A slow quarterly cadence backstops all four.

One rule holds on every run. A bad grade indicts a playbook file, so the finding takes the form of a proposed diff to that file and is never just a note.

On an ongoing basis, the kit says to track three measures: time-to-first-diagnosis, human-agreement rate and escalation rate. It also warns against misreading a quiet period. A quarter that passes with no playbook amendments does not show that the playbooks are perfect. The thing to check is whether entries in `lessons.md` are being promoted, since the graduation path may have stalled.